**Multiple managed sources on one machine in Claude Code**

Managed sources are the mechanisms that deliver an organization's Claude Code policy: server-managed settings, MDM or OS-level policy, a `managed-settings.json` file, and the Windows `HKCU` registry. When more than one of them delivers a policy to the same machine, Claude Code's default is to use one and ignore the others. An opt-in is available that makes Claude Code apply every source.